In the Claude Tag API, a beta available only to Claude Enterprise organizations, `oauth2_jwt_bearer` is one of four credential types that the API can add to a Bundle. With this type, Claude Tag signs a JSON Web Token (JWT) using RS256 and exchanges it for an access token, following RFC 7523. Claude Tag then adds the resulting access token to Claude's request in the `Authorization` header. You select the type by setting `auth.type` to `oauth2_jwt_bearer`.